The rulebooks that a board game publisher's tool produces keep stopping mid-chapter. The developer estimated how long a finished rulebook runs and set `max_tokens` just above that figure. The requests go to Claude Fable 5.1 at `xhigh` effort.

The estimate left out the thinking. Everything produced in one reply, including reasoning or drafting done beforehand, counts toward the single `max_tokens` limit. If the limit is reached before the reply is finished, the response is cut off. At `xhigh` and especially `max` effort, Claude Fable 5.1 can think for longer and might draft much of a long deliverable while thinking, which uses up part of that allowance.

So for long deliverables at `xhigh` or `max`, set `max_tokens` to cover the thinking plus the reply, not the expected reply length alone. If no quality gain was ever measured at `xhigh`, running at `high` is the simpler approach.